**Two different failures, same option. On `@anthropic-ai/sdk` v0.129.0 `compactionControl` threw at runtime, and on 1.0.0 it won't even type-check. Are these related?**

Yes, they are two stages of retiring client-side compaction in the Claude TypeScript SDK's tool runner. In v0.129.0 the option stopped working, and passing it threw an `AnthropicError`. Version 1.0.0, the first for API version `2026-10-21`, removes it altogether. Since it is absent from the tool runner's parameters type, TypeScript reports an unknown property. The module `@anthropic-ai/sdk/lib/tools/CompactionControl` was removed too, so delete any import from it.

Switch to server-side compaction, a beta that summarizes the conversation inside the API. The trigger needs at least 50,000 tokens.

```typescript
const runner = client.beta.messages.toolRunner({
  // ...
  betas: ["compact-2026-01-12"],
  context_management: {
    edits: [{ type: "compact_20260112", trigger: { type: "input_tokens", value: 100_000 } }]
  }
});
```